Optional fields and allowed `null` values are the remedy when a schema for structured outputs or strict tool use asks Claude Opus 5.6 for something the source text lacks. If such a value is required, the model can make one up or fail to match the schema, and a retry might not help. Prompt and schema also have to agree: a prompt that asks for `null` needs a schema that allows it.